**Is the stream used up once my loop exits?**

*Experienced Rust dev, newer to the Claude API. After `try_next()` runs dry I'd expect the stream to have nothing left. How do I still print how many tokens the reply took?*

An accumulating stream still has the assembled message for you. Provided you opened it with `accumulate()` before `.await`, the Rust SDK lets you await `final_message()` after the loop, and the count is at `message.usage.output_tokens`:

```rust
let mut stream = client.messages().create_stream(params).accumulate().await?;
while let Some(event) = stream.try_next().await? {
    // print or forward text
}
let message = stream.final_message().await?;
println!("\n{} output tokens", message.usage.output_tokens);
```

The events and the usage figure come from the same request.